Claude Models on Google Cloud comes in two forms that Access Transparency treats differently. Access Transparency is Anthropic's record of its personnel accessing customer content. The Anthropic managed form is covered: it generates events in the Compliance API, and customers read those events with Google Cloud credentials. The Google managed form is a partner-operated platform and has no coverage, so human access to content there produces no `anthropic_access` events.